**Q: I'm porting a script that updates our telemetry destination over to Claude Platform on AWS. I assume I keep `Authorization: Bearer $ANTHROPIC_API_KEY` and only swap the host?**

No, the authentication changes too. The Claude Platform on AWS request for updating a telemetry destination (the OTLP/HTTP endpoint that receives your OpenTelemetry spans) doesn't send an Anthropic API key as a bearer token. Instead, curl signs it with AWS Signature Version 4 (SigV4), using your AWS access key:

```bash
--aws-sigv4 "aws:amz:$AWS_REGION:aws-external-anthropic" \
--user "$AWS_ACCESS_KEY_ID:$AWS_SECRET_ACCESS_KEY"
```

The last part of the `--aws-sigv4` value, `aws-external-anthropic`, is the signing service name. The region in that value comes from the same `$AWS_REGION` variable as the hostname, `aws-external-anthropic.$AWS_REGION.api.aws`. Alongside the signature, the request carries the `x-amz-security-token` and `anthropic-workspace-id` headers.